**Who decides whether Claude changes a file**

Creating a folder, moving an image or saving a text file does not happen until the person at the keyboard agrees to it. A request for approval comes first, and that person can turn down any proposed action that they are uneasy about. Each request deserves a careful look before it is accepted. This approval step applies to all file system operations that Claude performs in Claude Desktop through the Filesystem Server, the Model Context Protocol (MCP) server that supplies tools for local files.